A technical writer at a consultancy had drafted extra documentation for a prompting course and wanted to contribute it. Her manager asked two things first: under what terms the project is shared, and whether she would have to agree to anything.

The contributing guidelines for the Bedrock edition of Anthropic's Prompt Engineering Interactive Tutorial handle both in a short licensing note. For the project's licensing, they point readers to the LICENSE file, so that file is where she and her manager can read the terms. For her own work, the guidelines state, "We will ask you to confirm the licensing of your contribution." She can expect that request as part of contributing, and she read the LICENSE file before sending her pull request.